Searches made only of spaces keep turning up in a freelance programmer's test runs for a recruiting agency, and he wants to turn them away with an error message of his own wording. Anthropic's mcp-builder Python guide, in the anthropics/skills repository, shows a custom Pydantic validator for this case inside the example server's `UserSearchInput` model. It is written by stacking `@field_validator('query')` on top of `@classmethod`:

```python
@field_validator('query')
@classmethod
def validate_query(cls, v: str) -> str:
    if not v.strip():
        raise ValueError("Query cannot be empty or whitespace only")
    return v.strip()
```

The method receives the value of `query` as `v`. When `v.strip()` leaves nothing, it raises `ValueError` with the message "Query cannot be empty or whitespace only". Any other value is returned stripped, so the tool works with the cleaned string.